**38 operations in four groups**

Six operations for Byos Storage, six for Cloud Recording, 21 for Sessions and five for Video SDK Reports add up to 38 endpoint operations. They occupy only 28 path templates, because one path can accept several HTTP methods: `/videosdk/sessions`, for example, takes both GET and POST. These counts, across 4 tags, describe the Zoom Video SDK API as inventoried by `video-sdk-api.md` in the partner-built Zoom plugin's `rest-api` skill.